An operations lead has two questions from her manager: what last night's long agent run cost, and how much Claude spend comes from the help desk's Slack channel. The Claude API's Get Cost By Dimension endpoint has a filter for each. `session_ids[]` limits the report to usage incurred by specific Claude Managed Agents sessions, identified by tagged session ID (`sesn_...`). `slack_channel_ids[]` limits it to usage originating from specific Slack channels. Each takes up to 100 items and pairs with `group_by[]=session_id` or `group_by[]=slack_channel_id`.

```http
GET /v1/organizations/analytics/cost?starting_at=2026-09-14T00:00:00Z&session_ids[]=sesn_...&group_by[]=session_id
anthropic-beta: analytics-usage-cost-2026-08-24
```

She needs the beta header and an Admin API key or an API key with the `read:analytics` scope. Organizations with HIPAA readiness enabled get a 400 error.